# How Claude Tag settings resolve in a Slack channel

Claude's behavior in a Slack channel can be configured at three levels: the channel itself, the workspace that holds it, and the Slack defaults, which are organization-wide values set in claude.ai. The Claude Tag API merges those levels for you and reports the origin of every value, which lets an admin confirm that Claude follows company policy. The API is in beta, uses the beta header `experimental-claude-tag-2026-10-21`, and is open only to Claude Enterprise organizations.

A channel that is read with `include_inherited` set to `true` comes back as a `slack_channel` object. Its `id` starts with `slch_`, and its `slack` object holds Slack's `workspace_id` and `channel_id`. Two parallel objects carry the configuration. The `settings` object holds `enabled`, `instructions`, `model`, `environment_id`, `guest_policy` and `reply_mode`. The `sources` object has the same keys and says where each value came from.

Each source has one of four types:

| Source type | Meaning | Extra field |
|---|---|---|
| `slack_channel` | The channel sets the value itself | `slack_channel_id` |
| `slack_workspace` | The value is inherited from the workspace | `slack_workspace_id` |
| `slack_default` | The value comes from the organization's Slack defaults | none |
| `default` | No level sets it, so the built-in value applies | none |

The last two names are easy to confuse. `slack_default` points to a value your organization set in claude.ai, while `default` means that nobody set a value at any level.

Instructions behave differently from the other settings. The text from every level is joined together, so the `instructions` entry in `sources` is a list, for example `[{ "type": "slack_default" }]`, where a setting such as `model` has a single source object.